**Is there one fix for every kind of bad tool input?**

*Claude API. QA filed three bugs: a string where a number belongs, an unknown argument, and a status outside my enum.*

Match the fix to the symptom.

| Symptom | Fix |
| --- | --- |
| Wrong parameter type | Add `strict: true` or `input_examples` |
| Parameter not in your schema | Add `strict: true` |
| Value outside the enum | Shrink the enum, or add `input_examples` showing valid choices |

One condition matters: `strict: true` applies only if your schema is in the supported subset. The likely causes are, in order, an ambiguous schema, over-generation without strict mode, and missing strict mode or an enum that's too large.